`oauth_scope` on the federation rule and `organization_role` on the service account are the pair of settings behind CI access to Anthropic's Admin API through workload identity federation. The rule carries `oauth_scope: org:admin`, and the service account that the rule targets has `organization_role` equal to `admin`. Both are part of the setup. This one rule comes with a restriction on how it is made: a human must create it in the Claude Console.